The roster declaration in a Claude Managed Agents (beta) `multiagent_20261001` block names the agents that the main agent can delegate tasks to. It is written as follows, with `[...]` standing for the entries:

```text
subagents: {"type": "enabled", "predefined_agents": [...]}
```

A roster is optional and holds no more than 20 agents. One setting makes it mandatory: with `subagents.inline_agents` disabled, at least one agent must be listed. Amazon Bedrock uses the older `coordinator` type in place of this block.